Before recreating a recurring Claude Cowork job, look through your existing scheduled tasks, because the original may still be active. Tasks that already moved to the cloud continue to run. The ones that stop are those still located on your computer that were created in Dispatch, and they stop at the point when Dispatch turns off for your account.